**Q: OpenAPI spec location and base URL for Zoom AI Services?**

Both are given in the "Zoom AI Services API" reference file of the Zoom plugin, a partner-built Claude plugin in Anthropic's knowledge-work-plugins repository:

```
OpenAPI JSON: https://developers.zoom.us/api-hub/ai-services/methods/endpoints.json
Base URL:     https://api.zoom.us/v2
```

That OpenAPI JSON is what the plugin's reference names as canonical, and the file's endpoint tables mirror the official Zoom API Hub OpenAPI document for the AI Services product area. Endpoints are listed as paths, such as `/aiservices/scribe/jobs` for batch jobs in Scribe, the product that the current AI Services surface focuses on, and `https://api.zoom.us/v2` is the base URL for those paths.